`inspection-to-capa` is a skill in the Claude for Manufacturing plugin, published in the GitHub repository anthropics/claude-plugins-official. The plugin numbers it Chain 2. It links two member skills in order, `ncr-writeup` → `root-cause-capa`, and runs a plant's quality chain end to end. The skill describes its own route as the path from "we found a bad part" to "we fixed the reason, and we can prove it." Its final products are the 8D, an eight-discipline corrective-action report, and the redacted customer pack made from that 8D.